**`oauth2_jwt_bearer`**

`oauth2_jwt_bearer` is a value of `auth.type` in the Claude Tag API (beta, Claude Enterprise plan). A bundle credential of this type holds a private key for the OAuth 2.0 JWT bearer flow. It takes `private_key` (a JSON string), `token_endpoint`, `issuer` and `audience`. Three more fields are optional: `subject`, `scope` and `jwt_lifetime_seconds`. In a shell heredoc body, with your own file and environment variables:

```bash
"auth": {
  "type": "oauth2_jwt_bearer",
  "private_key": $(jq -Rs . private.key),
  "token_endpoint": "$TOKEN_ENDPOINT",
  "issuer": "$ISSUER",
  "audience": "$AUDIENCE"
}
```